`previous_message_id` is the field inside the `diagnostics` request object that tells Claude API cache diagnostics which earlier response to compare against when looking for prompt divergence. On the first turn it is `null` (`None` in Python), which opts in although no prior message exists. On each later turn it holds the `id` of the previous response. In the Python SDK, where `r1` is the first response, the two argument forms are:

```python
diagnostics={"previous_message_id": None}   # first turn
diagnostics={"previous_message_id": r1.id}  # second turn
```